Bolt was among the customers quoted when Anthropic announced the general availability of Claude in Microsoft Foundry. Its statement read: "Running Claude models on Azure has given us the sustained throughput and reliability our enterprise customers expect. The combination of frontier model quality and enterprise-grade infrastructure is what makes Bolt viable for the Fortune 500."